On each request of a message thread, the Claude API applies top-level `cache_control` to the last cacheable block of that request's `messages`. Including it on every request therefore caches each turn, and it is a fixed field of the thread, one that has to stay the same. Message threads (beta, header `message-threads-2026-08-12`) store a Messages API conversation on the server but cache nothing on their own. No caching happens until the full conversation, counted together with `system` and `tools`, reaches the minimum cacheable length.